**Q: `web_fetch` in my Claude Managed Agents session can't get a vendor's changelog page. Environment has `limited` networking. Related?**

It can be. When a Managed Agents (beta) environment uses `limited` networking, its `allowed_hosts` list also applies to the `web_search` and `web_fetch` tools. Check whether the vendor's host appears in that list, and add it if the agent should reach it.

An environment with `unrestricted` networking behaves differently: it does not limit either tool, and neither does a self-hosted environment. The agent toolset is a second place to look, since it can disable a web tool with `enabled: false` or narrow it with `allowed_domains` / `blocked_domains`, separately from the environment's networking mode.